**The Respond automatically setting in Claude Tag**

Respond automatically is the Claude Tag channel setting behind untagged replies, those Claude sends without an @-mention. It lives in the channel's settings and can also be changed by message. This one turns untagged replies off:

```
@Claude only respond when someone @-mentions you.
```

The change applies to everyone in the channel, and Claude confirms it. If the organization has limited who can change a channel's settings, ask whoever manages Claude Tag for the channel.